The response procedure for a compromised MCP tunnel applies in Claude Enterprise when a certificate authority (CA) listed on the tunnel's page stays unexplained. It comes second. First, work with an Owner through "Revoke an unused certificate", which begins by ruling out an old CA that an install still serves. If that check doesn't explain the CA, follow the compromise response as well, even if the Owner revoked the CA.